On plans with usage limits, the ring below the message box in Claude Desktop Code sessions began showing plan usage in v2.42304.0 (2026-10-15). Context usage went to a Context card at the right of the conversation, among cards for environment, connectors, outputs, changes, servers and background tasks. A right-click on any card header selects the visible cards. This area, which third-party deployments lacked at that release, is the session rail; when hidden, it returns with the Show session rail button at top right.